**Terminal or browser: what are my options for watching a Claude Managed Agents session from the `ant` CLI?**

One command of the Anthropic CLI covers both styles, with a flag to switch:

```
ant beta:sessions connect
ant beta:sessions connect --web
```

Without the flag, you get an interactive viewer on the session. It has keybindings, and it shows an allow/deny prompt for tool calls, so you can permit or refuse a call from the viewer. With `--web`, the command starts a local viewer instead. That viewer has its own rules for its URL and for how long it lasts, so learn those rules before depending on the address. The `beta:` prefix is part of the command name and must be typed.